**New to operating this. We took self-hosted Claude Managed Agents from 0.14.0 to 0.20.0, added the encryption key it wanted, and the server boots. But the credentials we had stored earlier no longer work. Did we lose them?**

You have one step left. If the deployment had no encryption key before the upgrade, stored credentials don't work until you run this command afterward:

```bash
cma-server reseal
```

The key itself became mandatory for anyone upgrading from 0.14.0 or earlier: the server needs it to start. It's one of the database settings, `CMA_STORE__CREDENTIALS_ENCRYPTION_KEY`. So a deployment that never had a key does two things. It sets that variable so that the server can start, and then it reseals once the upgrade is done.